From 3.8 to 4.6 out of 5: that was the rise in developer satisfaction scores at one enterprise company after it implemented a Claude-based documentation assistant, with instant off-hours answers especially appreciated. Customers of the same platform reported 8-12 hours saved each week on documentation maintenance, and those with thousands of API developers were said to save hundreds of support hours a month through the assistant. These figures come from Anthropic's case study on Mintlify.